Tools that Claude should be able to use throughout a Slack workspace can be granted with a single request. The grant extends to the workspace's channels, and that includes the public ones. Using the Claude Tag API (a beta limited to Claude Enterprise organizations), look up the `slws_` ID with List Slack Workspaces. Then attach the Bundle, Claude Tag's named set of access, as a Slack workspace target. The Python SDK call is `bundles.targets.create`:

```python
client = anthropic.Anthropic()

target = client.beta.organization.claude_tag.bundles.targets.create(
    "capp_011CZkZjLP1cWxj5EtMmdgbq",
    target={"type": "slack_workspace", "slack_workspace_id": "slws_011CZkZnWa7xPc3uJfZe5LgT"},
)
print(target.id)
```